An IT administrator at a mid-sized law office keeps a spreadsheet of every connector the lawyers use with Claude, with a column for the tools each one exposes. A litigator asked her to add a Japanese legal research plugin, and she needed the exact tool names for the record.

The plugin was Legal Brain Agent, developed by Bengo4.com, whose MCP server gives Claude access to a Japanese legal database. Under its Tools heading, the marketplace listing shows a single entry:

```
ask_legalbrain
```

She entered that one name, lowercase with an underscore, in the tools column. No other tool appears on the listing. In the notes column she added that the lawyers would need a paid Legal Brain Agent contract before using it.